Having just reported a problem from inside Claude Code, a hobbyist named Greg gets curious about the report's journey. Where does it end up, is it protected along the way, and could any of this show up somewhere public?

Data that the Claude Code `/feedback` command sends to Anthropic is encrypted in transit with TLS. It is then stored in Google Cloud Storage, a service that encrypts stored data at rest by default.

There is one optional extra: a GitHub issue can be created in the public repository. It is not a required part of sending feedback, and Greg should keep in mind that the repository is public.

This describes reports that are actually sent to Anthropic. On a third-party provider such as Amazon Bedrock, `/feedback` saves a local archive instead.